Omar maintains a small open-source library. He turned his assistant's thoroughness up for a tricky migration and now worries that a one-line rename will set off a long, expensive investigation.

The setting he changed is Claude Code's effort level, which controls how much work Claude does on a request, including files read and checks run. According to Lydia Hallie's July 7, 2026 article on model and effort choice in Claude Code, higher levels make Claude more predisposed to double-check additional hypotheses or verify correctness. She adds that Claude generally won't artificially inflate usage on simple tasks at those levels. Her explanation is that Anthropic's team pays close attention to "overthinking" during model training, because overthinking degrades effectiveness. Omar's rename will therefore generally not be padded out with needless work, while the migration is more likely to get extra verification.